Alternative investments frequently sit in a different trust or entity from a household's liquid accounts, which makes it unsafe to assume they share the same titling or beneficiary. They can also lack an account number, so linking one to a custodian account depends on two things lining up: the same fund appearing among the custodian's positions, and the same owners. Anthropic's estate-and-tax-brief skill, in the Claude for Financial Advisors plugin, applies this matching method to data it pulls from an alts platform such as CAIS or iCapital.